**Q: I use Claude on my own most days and keep running out of room on Pro. Is Max meant for someone like me, or is it a business thing?**

The Claude Max plan is meant for you. It is a paid plan for individual consumers who collaborate with Claude frequently, work on a variety of tasks, and need higher usage limits than the Pro plan gives them. It is not the plan for organizations. If you were setting Claude up for colleagues as part of a company or other organization, the Team and Enterprise plans would be the ones to look at. For one person who keeps hitting the ceiling on Pro, Max is the step up.